In "Building AI agents for startups", Anthropic describes what a startup can do after its initial wins with AI agents. The article sets two conditions: agents are handling real work, and the team trusts them. Once both hold, the company can build something bigger, namely shared systems that work across multiple functions. Over time, Anthropic says, those systems can take on the complex, high-stakes processes that drive business outcomes.